A "golden set," as defined in Anthropic's "The Claude Code guide for startups" (Michael Segner, August 20, 2026), is a group of verified question-answer pairs that a team uses to verify an agent's accuracy. The guide recommends that every startup maintain multiple sets of evals (evaluations) for its key use cases and update them regularly. Its stated reasons are to prevent drift and to evaluate future models.